No encryption key means no server startup once self-hosted Claude Managed Agents is upgraded past 0.14.0. A deployment that ran without a key has a second consequence to handle: the credentials that it stored stay unusable until `cma-server reseal` has run after the upgrade. Plan for the key before you switch releases. It belongs among the database settings, under the name `CMA_STORE__CREDENTIALS_ENCRYPTION_KEY`.